An internal help bot at a data-analysis firm should behave as a coding assistant and show its examples in Python, whichever employee is asking. The developer needs a place for that standing instruction, separate from the questions people type.

In the Claude API this is the system prompt, the text that sets how the assistant should act. The Anthropic Python SDK takes it as `system`, a top-level parameter of `client.messages.create` that sits beside `model`, `max_tokens` and `messages`.

```python
response = client.messages.create(
    model="claude-opus-5-6",
    max_tokens=16000,
    system="You are a helpful coding assistant. Always provide examples in Python.",
    messages=[{"role": "user", "content": "How do I read a JSON file?"}]
)
```

The employee's question stays in `messages` with the `user` role. The instruction does not go in as a first message with a `system` role, because such an entry cannot be `messages[0]`.